# Code review: syncing recently active remote sessions

A Python job is meant to collect remote sessions (Cowork sessions in Anthropic-managed cloud environments) that have had transcript activity since its last run. It calls the Compliance API endpoint `GET /v1/compliance/apps/sessions/remote` with these query parameters:

```python
first = {"updated_at.gte": last_run, "user_ids[]": team_ids}
later = {"order_by": "updated_at", "page": next_page}
```

**The first request lacks a sort key.** `updated_at.gte` and `updated_at.gt` both require `order_by=updated_at`. The default is `created_at`, which lists the newest sessions first, whereas `updated_at` lists the least recently active first.

**`user_ids[]` does not belong here.** With `order_by=updated_at`, no filter other than `organization_ids[]` is allowed alongside the `updated_at` bound. The filter has its own constraints in any request: it takes 1 to 10 IDs, and because it matches the owning user, it drops agent-owned sessions.

**Later pages lose the time bound.** Sorting by `updated_at` needs `updated_at.gte` or `updated_at.gt` on every page, not only on the opening request.

**`last_run` is unchecked.** On the first page, the bound must lie within the last 30 days, so a job that has been stopped for longer cannot resume from its stored time.

The corrected parameters share one base:

```python
base = {"order_by": "updated_at", "updated_at.gte": last_run}
first = dict(base)
later = {**base, "page": next_page}
```

`last_run` is an RFC 3339 timestamp. `gte` selects activity at or after it and `gt` selects activity after it, but either can also return sessions whose activity came shortly before that time. The code that consumes the results should accept such entries and not treat the bound as an exact cutoff.